**`create_outcome_unknown`: status, message and response**

`create_outcome_unknown` is a credential error of the Claude Tag API with status `503`. It follows a request to add a credential to a Bundle when the API couldn't confirm that it stored the credential. The message is:

```text
the credential may or may not have been stored; send the request again, which adds no duplicate
```

Send the same request again, because the resend doesn't create a second credential. The Claude Tag API is in beta, and only Claude Enterprise organizations have access to it.